Directory endpoints in Anthropic's Compliance API enumerate the structure of a Claude Enterprise tenant: linked organizations, members, roles, and directory groups. The API also reads each organization's effective settings, meaning the settings in force there. With a key that covers the parent organization, directory data comes from every linked organization, both claude.ai and Claude Console. These calls require a Compliance Access Key with the relevant scope.